Both of Kwame's connections to Zoom open without errors, yet his sales-call recorder receives no audio. He wants the exact order of messages needed before data starts.

According to the Zoom plugin for Claude, RTMS (Zoom's live media streaming flow) uses two WebSockets, a signaling socket and a media socket, and each message carries a numeric `msg_type`. First, the client connects to the signaling WebSocket and sends a handshake with `msg_type` 1. It receives the handshake response, `msg_type` 2, and extracts the media server URL from it. Next it connects to the media WebSocket at that URL and sends a handshake with `msg_type` 3, then receives the media handshake response, `msg_type` 4. Finally it sends Client Ready, `msg_type` 7, to the signaling socket, not the media socket. Media data comes after that step, and Kwame's recorder had never sent the `msg_type` 7 message.